Three questions about a Claude Managed Agents agent can be answered from the `anthropic_beta_agents` data source in the Anthropic Terraform provider. Can the agent start workflow runs? That is reported by `workflows`. Can it spawn session threads? That is reported by `subagents`. Can the session's primary thread consult an advisor model? That is reported by `advisor`. All three attributes are read-only, and together they make up the block named `multiagent_20261001` under `items.multiagent`:

```text
items.multiagent.multiagent_20261001.workflows
items.multiagent.multiagent_20261001.subagents
items.multiagent.multiagent_20261001.advisor
```